A computer science student living far from California, England and Japan had no travel budget in spring 2026. He still wanted to follow the talks at Anthropic's developer event, and he suspected some would fall during his classes.

Anthropic's March 18, 2026 announcement of Code with Claude, its developer conference, covered both problems. It stated: "Livestream access as well as recordings of sessions will be available to all." He could register for the livestream to watch as sessions happened, and he could turn to the recordings for any he missed. In-person attendance worked under tighter rules. A seat in San Francisco, London or Tokyo required an application, because space was limited and attendees were to be picked by random drawing. The student could leave that application aside and use the livestream registration that Anthropic offered alongside it.